An engineering lead named Adaeze is deciding which Claude add-ons to recommend to her small team. Before she suggests one for working with their saved API calls, she wants a plain inventory: what pieces come with it, and where do those pieces run?

For the Bruno plugin in the Claude marketplace, the "What's included" part of the listing names a single item. It is a connector, also called Bruno, and it is marked "Runs on your computer." So each teammate who adds the plugin gets a connector that operates on that person's own computer. This matches how the plugin treats Bruno API collections, which it lets users discover, inspect, edit, and run from Claude: the requests, folders, and environments in those collections stay as plain files on the user's machine.